A connector pointing at mcp.ando.so and a set of six skills covering alerts, miniapps, catch-ups, app connections, first-agent setup and work coordination are what a user gets from one team-messaging plugin on the Claude marketplace. The skill names are ando-alert-channel, ando-build-mini-app, ando-catch-up, ando-connect-apps, ando-connect-first-agent and ando-coordinate-work. This package is the Ando plugin for Claude, and the connector inside it carries the Ando name too.